**What shape does `input_examples` take? One object? A string? And must each sample fill in every parameter?**

It's an array of input objects, set on the Claude API tool definition as a sibling of `name`, `description` and `input_schema`. Every object must be valid according to `input_schema`, so required parameters must appear and optional ones can be left out. In Python:

```python
{
    "name": "get_weather",
    "description": "Get the current weather in a given location",
    "input_schema": {
        "type": "object",
        "properties": {
            "location": {"type": "string"},
            "unit": {"type": "string", "enum": ["celsius", "fahrenheit"]},
        },
        "required": ["location"],
    },
    "input_examples": [
        {"location": "San Francisco, CA", "unit": "fahrenheit"},
        {"location": "Tokyo, Japan", "unit": "celsius"},
        {"location": "New York, NY"},
    ],
}
```

Here `location` is required and `unit` is optional, so the New York entry is valid without a `unit`. The descriptions are trimmed for space; real ones should be detailed.